**Q: Let me check my understanding. Once the user approves my Zoom App in the browser, Zoom calls my redirect URI, and my backend is the one that sends them back into the Zoom client?**

That's right. In the web-based flow described by the Zoom Apps SDK OAuth reference in the partner-built Zoom plugin (Anthropic's knowledge-work-plugins repository), Zoom redirects to `YOUR_REDIRECT_URI?code=AUTH_CODE&state=STATE` after the user authorizes. Your backend then works through four steps in order. It validates the `state`, exchanges the `code` for tokens, gets a deeplink (a URL that opens the app in the Zoom client), and redirects the user to the Zoom client with it.